**Claude refused in the middle of a tool call: is fallback possible?**

A refusal can arrive while Claude is inside a tool call, and a fallback model can still pick up the turn in that situation. The condition is that the Claude API request has two things in place: it uses server-side fallback, and it enables Resumable Messages, the beta feature that uses the header `resumption-2026-10-08`.